**Choosing a path on which Claude's Office add-ins can run code**

Running code from a Claude Office add-in rules out three third-party options: Amazon Bedrock, Vertex AI, and Microsoft Foundry deployments hosted on Azure. What remains is a Foundry deployment hosted on Anthropic, reached directly or through a gateway detected as routing to Foundry, or a gateway detected as routing to the Anthropic API. The provider must also permit it, which the add-in tests at connection time and on every model change. Users who sign in with a Claude account have this feature, code execution, as well.